**Q: Once an MCP extension hits Stable, it's switched on automatically, right? I figured opt-in was only for the experimental stuff.**

That's not how it works. Extensions to the Model Context Protocol are always disabled by default, and the developer has to opt in explicitly. The rule is identical at all three lifecycle stages: Experimental, Beta and Stable.

MCP Apps and OAuth Client Credentials, for example, are Stable extensions, yet they stay off until you enable them, just as a Beta extension such as MCP Events does. An extension's stage decides which changes are allowed, who approves them and what implementers can expect. It has no effect on whether the extension is on by default.